### Withdrawing a policy attestation from PHP

To withdraw a policy attestation on a beta user profile, PHP code sets that value to null, whereas a value that stands is an object. As of Anthropic PHP SDK 1.18.0 (2026-12-07), the beta user profiles resource sent no beta value by default, so both reads and writes of attestations needed `platform-efs-attestation-2026-11-05` passed explicitly. The eligibility list methods were the exception and supplied it on their own. The field holding the attestations is `policy_attestations`.